A developer at a translation agency is loading Claude consumption figures into a spreadsheet. She wants one parser for both token counts and dollar figures, and she had assumed each report would need its own.

Anthropic's Usage and Cost Analytics API, which is in beta, gives every row the same three-part layout. `starting_at` and `ending_at` state the period the row covers. `group` holds every dimension, meaning each attribute such as model or workspace that results can be broken down by. The third part carries the metrics: it is named `usage` on `GET /v1/organizations/analytics/usage` and `cost` on `GET /v1/organizations/analytics/cost`.

Her parser can therefore read the period and `group` identically for both endpoints and switch only on the metrics key. Direct HTTP requests need the `anthropic-beta: analytics-usage-cost-2026-08-24` header and an `anthropic-version` header.